To record a new matter in Anthropic's Litigation Counsel Plugin, counsel go through uniform intake, which writes a `matters/[slug]/` directory and appends to `_log.yaml`; the command is `/litigation-legal:matter-intake`. Adding a dated event to a matter's history, which also refreshes `last_updated` in the log, is done with `/litigation-legal:matter-update [slug]`. Taking a matter out of the active portfolio archives it without deleting it, and that is the job of `/litigation-legal:matter-close [slug]`.